**Tracing a wrong note back to the step that wrote it**

Arjun's recipe-planning agent saved "serves 40" where it should have saved "serves 4". He wants the exact run and step responsible, and so far he has been guessing from timestamps.

Managed Agents memory stores on Amazon Bedrock (beta) record this on the memory version, the entry for that one change. When an agent wrote it through a memory tool, the `created_by` field returned by List Memory Versions is a `session_actor`:

```json
"created_by": {
  "session_id": "sesn_011CZkZAtmR3yMPDzynEDxu7",
  "session_thread_id": "sthr_011CZkZVWa6oJjw1rgXZpnBt",
  "tool_use_id": "sevt_011CZkZHLu7fYzm1hXNPeRjv",
  "type": "session_actor"
}
```

Here `session_id` (`sesn_...`) identifies the session, `session_thread_id` (`sthr_...`) identifies the thread whose agent made the call, and `tool_use_id` (`sevt_...`) is the `id` of the call's `agent.tool_use` event. That last value points Arjun to the single tool call.